When every person has an AI assistant working independently, the result is more fragmentation, not less. The industry nonetheless defaulted to individual-first AI because that is the easiest problem to solve technically, even though coordination is what breaks at enterprise scale. A brief drafted in five minutes still waits on reviews and shared launch timelines. This argument comes from Arnab Bose, Chief Product Officer at Asana, who told Anthropic that AI raises what he called the "coordination tax."